**How to upgrade scvi-tools and confirm that it still runs**

These steps follow the scvi-tools environment setup reference in the bio-research plugin, which Anthropic publishes in the anthropics/knowledge-work-plugins repository on GitHub.

**Step 1: Upgrade.** To bring only scvi-tools to its latest version, run the first command below. To upgrade it along with its dependencies scanpy, anndata and torch (PyTorch), run the second.

```bash
pip install --upgrade scvi-tools
pip install --upgrade scvi-tools scanpy anndata torch
```

**Step 2: Reinstall cleanly if there are issues.** When problems appear, the reference recommends a clean install. It removes the package, purges pip's cache and installs the package again, in that order:

```bash
pip uninstall scvi-tools
pip cache purge
pip install scvi-tools
```

**Step 3: Load sample data.** The quick test begins with a sample dataset fetched by `scvi.data.heart_cell_atlas_subsampled()`. Printing its shape confirms that the data loaded.

```python
import scvi
import scanpy as sc

adata = scvi.data.heart_cell_atlas_subsampled()
print(f"Loaded test data: {adata.shape}")
```

**Step 4: Build a model and train it briefly.** The data is registered with the scVI model class, using the `counts` layer and `cell_source` as the batch key. A model is then created with `n_latent=10` and trained for a single epoch.

```python
scvi.model.SCVI.setup_anndata(adata, layer="counts", batch_key="cell_source")
model = scvi.model.SCVI(adata, n_latent=10)
print("Model created successfully")

model.train(max_epochs=1)
print("Training works!")
```

A run that prints all three messages has loaded the data, created the model and finished one epoch of training.